**Why does signing in to the Claude Science desktop app just stop at claude.ai?**

Four causes are possible. First, access to the app may have ended for your plan: the standalone app has closed, with access ending on December 16, 2026 (January 8, 2027 for Enterprise), and Claude Science is now in Claude. Second, your account may not be able to use the Claude Science desktop app. Third, the redirect back to the app may have failed; in a browser tab or in the Windows app, select **Paste code instead** on the sign-in screen to sign in with a code. Fourth, your Team or Enterprise organization may not have enabled Claude Science yet.